A developer who wants long Claude conversations summarized automatically, and who deploys either on Google-managed Google Cloud or on Anthropic-hosted Microsoft Foundry, has one model list to check for both. Those platforms, named Claude Models on Google Cloud (Google managed) and Microsoft Foundry (hosted on Anthropic), match model for model in their support of the feature. It is called threshold compaction, it has beta status on each, and it is reached through the Messages API.